**`CLAUDE_CODE_DISABLE_SUBSTITUTION_RM_PROMPT` in Claude Code**

`CLAUDE_CODE_DISABLE_SUBSTITUTION_RM_PROMPT` set to `1` turns off one of Claude Code's critical-path checks: the one for a recursive `rm` whose target is entirely the output of a command substitution, for example `rm -rf "$(cat target.txt)"`. Every other critical-path check keeps running. The variable requires Claude Code v2.1.281 or later and belongs in the environment that launches Claude Code, because a copy delivered through a settings `env` block is ignored.

```bash
export CLAUDE_CODE_DISABLE_SUBSTITUTION_RM_PROMPT=1
claude
```